Dmitri holds AWS credentials and is unsure what to put after `Bearer` in a command that lists the flagged-message cases Anthropic has sent his company. On Claude Platform on AWS, the curl call to List Review Cases (a beta Claude API endpoint) has no bearer API key. It authenticates with AWS SigV4, which signs the request with his AWS credentials. Three options take the place of the bearer header: `--aws-sigv4` names the region and `aws-external-anthropic`, `--user` passes the access key ID and secret, and the `x-amz-security-token` header carries the session token.

```bash
curl https://aws-external-anthropic.$AWS_REGION.api.aws/v1/compliance/review/cases \
    -H 'anthropic-version: 2026-10-21' \
    --aws-sigv4 "aws:amz:$AWS_REGION:aws-external-anthropic" \
    --user "$AWS_ACCESS_KEY_ID:$AWS_SECRET_ACCESS_KEY" \
    -H "x-amz-security-token: $AWS_SESSION_TOKEN" \
    -H "anthropic-workspace-id: $ANTHROPIC_AWS_WORKSPACE_ID"
```

The access key ID and the secret access key are joined by a colon.